**Q: My Zoom Windows Meeting SDK app runs fine on my development PC and fails on the customer's machine. My guess is that their machine lacks the Visual C++ runtime. Am I on the right track?**

You are. The deployment guide in the Zoom plugin, published in Anthropic's knowledge-work-plugins GitHub repository and based on Zoom Windows Meeting SDK v6.7.2.26830, lists exactly this symptom and gives the cause as a target machine missing the VC++ (Microsoft Visual C++) redistributable. It offers two fixes: bundle the runtime DLLs with your app, or require installation of the VC++ 2019 Redistributable. Its deployment checklist also says to test on a clean machine without Visual Studio installed.